**Looking for tools closer to a specialty**

A biotech research associate, Hana, browses the ready-made setups in Claude and wants a collection aimed at her field instead of general office work.

Claude plugins bundle skills, connectors and sub-agents, and they are collected in marketplaces. Anthropic provides built-in marketplaces. Knowledge Work is added by default, and others such as Life Sciences, Financial Services and Legal can be added:

1. Open the Customize menu and go to the Plugins tab. On the web, claude.ai/customize also works.
2. Click "Add," then select "Add marketplace."
3. Choose Browse Anthropic sources.
4. Click "Add" next to the marketplace, then click "Done."

Hana adds Life Sciences. If her organization limits which marketplaces can be added, an Owner can tell her which sources are permitted.